An organization's database contents are left unchanged, and only the data sources it has connected are read, according to the Claude marketplace listing for the Motley AI plugin. The listing's wording is: "Motley reads only the data sources your organization connects. It does not change the data in your databases." What users with the editor role can edit through the plugin are the semantic definitions, such as how a metric is defined.